Preparing Claude for possible scenarios is a technique for role-based applications on the Claude API. The developer includes in the prompt a list of common scenarios and the response expected for each one. That list "trains" Claude, through the prompt text itself, to handle diverse situations without breaking character, meaning without stepping out of the persona it was assigned.